**Q: If AI-generated code runs and does the job, isn't that good enough? What else would AI Fluency for Builders have me check?**

"It works" is the bar that AI Fluency for Builders wants you to move past. Under Discernment, one of the four competencies in its 4D Framework, this Claude Academy course teaches you to evaluate AI-generated work, code included, across five lenses: correctness, quality, fit, experience and responsibility. Correctness is therefore only one of five checks. The two-lesson module "Discernment for builders" also covers critiquing AI-generated designs and AI-built user experiences with feedback specific enough to act on, so that your taste becomes the differentiator.